etoro's internal agents, which are built on Claude Code, watch the company's logs and every release. Anthropic's etoro case study reports that most of what these agents find is fixed within hours. This replaced an earlier pattern at the trading and investing platform: before the agents, production issues surfaced through customer reports or manual log checks.